A developer calling the Claude API directly may want to upload a document once and then use it both in ordinary Messages API requests and in Managed Agents sessions. That combination works with all models, with no need to send the content again each time. The feature behind it is the Files API: each upload receives a `file_id`, and on the Claude API the Messages API and Managed Agents are both supported ways to use it.